**Q: Close packet from month-end-prep: what are the files called, and where do they get saved?**

A: The month-end-prep skill in Anthropic's small-business plugin puts the year and month in each filename, using the ISO 8601 year-month form `YYYY-MM`. For March 2024, the workbook and the PDF summary are named like this:

```
close-packet-2024-03.xlsx
close-packet-2024-03-summary.pdf
```

The PDF carries the same stem as the workbook, with `-summary` added before the extension. Both files go to the Desktop by default. If you specify a preferred path, the skill's Close Packet Format Reference says to use that path instead.